"Use subagents" is a phrase that you append to a request in Claude Code when you want Claude to throw more compute at the problem. Subagents are agents that take on individual tasks apart from the main agent you are talking to. Offloading tasks to them has a second benefit: the main agent's context window stays clean and focused.